# Decision guide: turning off compaction or updates in Claude Code

Compaction and updates each come with a pair of Claude Code environment variables. The narrower variable stops the automatic behavior and leaves the manual command working. The broader one stops both.

| Goal | Variable | Manual route |
| --- | --- | --- |
| Decide yourself when compaction happens | `DISABLE_AUTO_COMPACT=1` | `/compact` remains available |
| Allow no compaction at all | `DISABLE_COMPACT=1` | `/compact` is disabled |
| Decide yourself when to update | `DISABLE_AUTOUPDATER=1` | `claude update` still works |
| Block automatic and manual updates | `DISABLE_UPDATES` | `claude update` is blocked |

**You want control over compaction timing.** Choose `DISABLE_AUTO_COMPACT`. It switches off automatic compaction and idle compaction together. It also overrides the `autoCompactEnabled` setting, so enabling that setting won't bring automatic compaction back while the variable is `1`.

**You want compaction gone.** Choose `DISABLE_COMPACT`. It covers every form of compaction, including the `/compact` command and the summarize options in the rewind menu. It is the wrong choice for anyone who still expects to compact by hand.

**You want to update on your own schedule.** `DISABLE_AUTOUPDATER` ends automatic background updates only. It does not stop a person from running `claude update`; blocking that as well takes `DISABLE_UPDATES`.

To keep both manual commands while stopping both automatic behaviors, add this to `~/.claude/settings.json`, where the `env` block applies each time `claude` runs:

```json
{
  "env": {
    "DISABLE_AUTO_COMPACT": "1",
    "DISABLE_AUTOUPDATER": "1"
  }
}
```